When an entity has to be assigned to a Zoom Phone device, the request is `POST /phone/devices/{deviceId}/extensions`. Reversing the assignment needs one more path parameter, the extension ID, and uses `DELETE /phone/devices/{deviceId}/extensions/{extensionId}`. In the Zoom Phone API inventory kept by the Zoom plugin in Anthropic's knowledge-work-plugins GitHub repository, both calls belong to the Phone Devices tag. The assigning call has the operation ID `addExtensionsToADevice`, and the unassigning call is `deleteExtensionFromADevice`.